**When one mistake costs $1,000**

Imagine a task where a single incorrect output from a Claude model costs $1,000, for instance because a client ends up seeing it. In that situation the model needs to be right on 100% of your eval cases, and its price becomes close to irrelevant. The general rule behind this example is that the required share of correct cases rises with the cost of one error. Working out that cost is how you set the accuracy floor, the pass mark a model must reach before you would ship it.